Bio Research, a plugin for Claude, can convert the output files that lab instruments produce into Allotrope Simple Model format. Its marketplace listing states that this conversion supports 40+ instrument types. The listing counts file conversion among the plugin's features for translational work, next to clinical trial protocol generation and a research problem selection framework.